**Q: We're planning flyers and some newspaper ads for our trial. A colleague says the NIH/FDA protocol template in Anthropic's Clinical Trial Protocol skill requires us to name every paper and site where an ad will run. Is that so?**

No. The template suggests describing the types of recruitment strategies you plan, and its examples are patient advocacy groups, a national newspaper, local flyers and social media. It states that the specific names of where advertisements may be placed are not needed. For your trial, naming the categories (local flyers and newspaper advertising) fits that guidance. The information can go in Section 5.5, "Strategies for Recruitment and Retention," or in the manual of procedures (MOP).